To make sure that a stopped session doesn't resume after you upgrade self-hosted Claude Managed Agents from 0.14.0, act on its agent ahead of the upgrade. A pause that was applied to a single session in 0.14.0 doesn't guarantee that it stays stopped on the new release. The step that does keep it stopped is pausing the agent, which halts all of the agent's sessions together.